`enforcement_actions` is the list on a Claude API user profile that shows its open enforcement actions. Each entry has a `type` of `restriction` or `ban`, an `id`, a `reason`, an `opened_at` time, and an `expires_at` that is a time or `null`. After a `user_profile.enforcement_action_resolved` event (organization webhooks beta, delivery not live), the resolved action is gone from the list. Requests with `user-profiles-2026-09-04` or an earlier user profiles beta omit the field.